**AWS SDK package 1.0.0 (TypeScript) and API version 2026-10-21**

Version 1.0.0 of the AWS SDK package in Anthropic's TypeScript SDK repository (`packages/aws-sdk` in `anthropic-sdk-typescript`) was released on 2026-10-21. It added support for the new API version 2026-10-21, whose name matches the release date. This addition counted as a feature and was also marked as a breaking change, a warning relevant to anyone upgrading from 0.9.0.